# Interview question: "Your Claude Compliance API client got a 404. What do you check?"

A strong answer starts with the message in the error body, because several situations share this status.

**Does the message name a resource or a resource type?** If so, the ID in the path does not exist or has been deleted. For an ID that worked before, deletion is the usual explanation. A good candidate lists the routes: a Compliance API delete call, which is permanent, or a retention policy. For a file or an artifact there is a third, in which a user deleted its chat in claude.ai.

**Is it only `Not found`?** Then the request carried no accepted credential, or the path is wrong. This says nothing about any record, and even a list endpoint can answer this way. The candidate earns credit for adding that the Security posture endpoint differs, since its bare `Not found` is not an authentication failure.

**Is it `Local sessions are not available.`?** Local sessions run on users' machines. While their endpoints are unavailable to the parent organization, all of them return this message, the list call among them. The session ID is irrelevant, the outage can pass, and the client should hold on to the IDs it has queued.

**Could timing explain it?** A remote session, one that runs in the cloud, has no transcript while its status is `pending` and it is being provisioned. Its messages endpoint answers 404 until the session starts. A file in the new projects experience usually answers 404 to an ID from before its last save, even though the file still exists.

A weak answer treats all four cases as "deleted".